**Q: Help! I was going through the little slide previews in Claude Slides, tapped Backspace, and a whole slide vanished. Is it gone for good?**

Press Cmd+Z on Mac or Ctrl+Z on Windows and the slide comes back. In the list of thumbnails in Claude Slides, Delete or Backspace removes the focused slide right away, although a deck always keeps at least one slide.

For safe browsing, press F6 until you reach the thumbnail list. The Left and Right arrow keys then move between slides, and the editor shows each one as you go. Home jumps to the first slide and End to the last. When you find the one you want, Return (Enter on Windows) moves you onto that slide in the editor.